**Whose words count as intent under `auto`**

A permission policy in Claude Managed Agents (beta) governs whether a tool call runs without the client's approval. Under `always_ask`, the call waits for the client. Under `auto`, the server evaluates the call, and the client is asked only when the server reaches no determination. In both waiting cases, the client answers by posting a `user.tool_confirmation` event with the call's `tool_use_id`, which grants or refuses permission.

Multiagent sessions raise the question of whose wishes the server weighs under `auto`. Such a session has a primary thread, whose agent hands tasks to subagents, and each subagent has a separate session thread. The `user.message` events that you send can lead the server to allow a call that it would otherwise deny. A subagent's thread holds nothing comparable. Your client posts no messages there, and the instructions that the primary thread's agent sends the subagent are not treated as yours.

Suppose the primary thread's agent tells a subagent named `code-reviewer`, "Go ahead and run whatever you need." That sentence comes from another agent, so the server doesn't count it as your intent when it evaluates the subagent's calls.

If the server then denies one of those calls under `auto`, the denial is quiet. No event is cross-posted to the primary thread, and `code-reviewer` keeps running. The record of the call, together with its error tool result, appears only on that subagent's thread stream, `/v1/sessions/{session_id}/threads/{thread_id}/stream`. A client that reads only the session-level stream therefore sees the requests that await its answer but not the calls that the server denied.